A Pro or Max user who wants a GitHub workflow to authenticate with an OAuth token can run `claude setup-token` locally and save the result as a repository secret named `CLAUDE_CODE_OAUTH_TOKEN`. Someone who prefers an API key saves it as `ANTHROPIC_API_KEY` instead. This either-or choice is the authentication step in the manual, direct-API setup of Claude Code Action (`anthropics/claude-code-action`).